Dale owns an auto repair shop and pays through Gusto, but he isn't sure where his mechanics' hours are actually kept. He just wants them counted.

The payroll-prep skill in Anthropic's Small Business plugin has Claude read hours with Gusto's `list_time_records` tool, passing the period start and end, and check the `source` field first. Its value tells Claude how to read what follows:

- `native`: shifts with clock-in, clock-out and breaks.
- `third_party`: timesheets. Claude calls `get_time_sheet` on a timesheet's top-level id to get the per-day lines.
- `none`: there are no hours here, so Claude uses the spreadsheet path, the skill's fallback for uploaded timesheets.

If Dale's records come back as `none`, his mechanics' hours have to come in through a spreadsheet upload instead of from Gusto.